A mobile team has Claude in their Slack channel and uses it happily for other work. Then Oksana, the tech lead, wants it to read their app's code and prepare a small fix, and she needs to know what to ask the admin to set up first.

The answer in Claude Tag is the Code connection to GitHub. A connection links a channel to an outside service, and this one is required for repository work. It is what lets Claude clone a repository, read the repositories granted to the channel, and open draft pull requests.

Oksana can check the current state by posting `@Claude what can you access from this channel?`, which also lists the reachable repositories. If GitHub is absent, an admin adds the connection and grants the app's repository to the channel. She then names that repository in her first message.